**Q: I deployed Claude for Outlook from Integrated apps in the Microsoft 365 Admin Center. That covers the permissions too, doesn't it?**

It doesn't. Deployment through Integrated apps puts the add-in in front of people, but access to their data is a separate step. Claude for Outlook reads mail and calendar data through Microsoft Graph, and that needs its own consent grant.

The grant is given once and applies to your whole Microsoft 365 tenant. Two roles can give it: a Global Administrator or a Cloud Application Administrator. If you hold neither role, ask someone who does to open the admin consent link in a browser where they are signed in to the tenant.